**I'm new to Claude Code hooks. How would a script know whether changing models right now throws away my prompt cache?**

Use a PreModelSwitch hook, available from Claude Code v2.1.251, which runs before a model switch you or a client requested. Two of its input fields describe the cache. `prompt_cache_warm` is a boolean that is `true` when the current model's prompt cache is likely still warm, and in that case the switch forfeits it. The word "likely" matters, since the flag is not a guarantee. `cache_ttl` is a string giving the main conversation's prompt cache lifetime at the moment of the switch, and it is either `"5m"` or `"1h"`.

A session with a warm, five-minute cache would send:

```json
{
  "prompt_cache_warm": true,
  "cache_ttl": "5m"
}
```